As soon as streamed text stops coming, an irrigation scheduler for greenhouses parses it and sends the watering plan to the valves. Once in a while the plan from Claude Opus 5.6 ends partway through a zone, and the parser throws an error.

The scheduler uses structured outputs on the Claude API, with its schema in `output_config.format`, so it expected complete JSON every time. A response can still end early, because a refusal or the token limit can stop it. The stop reason is the value that says why a response ended, and in a stream it arrives in the `message_delta` event.

The fix is a change of order. The scheduler collects the streamed pieces, waits for `message_delta`, and checks the stop reason there. Only after that check does it parse the JSON and act on the watering plan.